Turning a set of example inputs into a number someone can trust takes several steps when evaluating a Claude-powered application. The inputs are loaded, the app is run on each, each output is graded, and results for every case are saved to disk. A final printed line then reports the headline score with a confidence interval, showing whether the result is real or just noise. The script or test file that performs all of this is the eval runner.